Anthropic skills are the pre-built skills in the Claude apps for creating Excel, Word, PowerPoint, and PDF documents. They activate automatically when they are relevant to your request. Like other skills, which are directories of instructions, scripts, and resources, they run in Claude's code sandbox, so **Code execution and file creation** must be on. Skills are available on the Free, Pro, Max, Ultra, Team, and Enterprise plans.